Accepting cookies, executing a financial transaction and agreeing to terms of service are examples of tasks that require affirmative consent. When Claude is driving a browser, a suggested precaution is to have a human confirm such tasks, along with decisions that may have meaningful consequences in the real world. Developers who build browser automation into their own products are also asked to tell end users about the relevant risks and get consent first. Both points come from Anthropic's README for the Browser Automation Demo with Claude, `browser-use-demo` in `claude-quickstarts`.